**Bare hostnames, 64 at most, never empty**

A value like "https://docs.example.com/guide" carries a scheme and a path, so it does not fit a Managed Agents web fetch domain list; the entry should be just "docs.example.com", and ports are excluded too. Up to 64 hostnames are accepted per list, while `[]` is rejected and the field should be left out instead. These constraints govern `allowed_domains` and `blocked_domains`, which cannot be combined, on the `web_fetch` override of `agent_toolset_20260401` in the Claude API's `POST /v1/agents` (beta header value `managed-agents-2026-04-01`).

```json
{"name": "web_fetch", "blocked_domains": ["ads.example.com"]}
```